Two teams at a language school share video code, one with a WinForms classroom app and one with a WPF app. Aiko, who reviews both, asks how each should hand an incoming camera frame over to the thread that owns the window.

The Zoom plugin's UI Integration Guide for Zoom Video SDK Windows says frames must be marshaled to the UI thread, and each framework does it differently. WinForms checks `InvokeRequired` and calls `BeginInvoke`:

```csharp
if (InvokeRequired) {
    BeginInvoke(new Action(() => OnPreviewVideo(sender, e)));
    return;
}
```

WPF checks `Dispatcher.CheckAccess()` and calls `Dispatcher.BeginInvoke`:

```csharp
if (!Dispatcher.CheckAccess()) {
    Dispatcher.BeginInvoke(new Action<object, VideoFrameEventArgs>(OnPreviewVideoReceived), sender, e);
    return;
}
```

The tests point in opposite directions: WinForms re-dispatches when `InvokeRequired` is true, while WPF re-dispatches when `CheckAccess()` is false. Aiko should look for the `!` in the WPF version.